An administrator who finds the usage tier's cap too high on Claude Models on Google Cloud (Anthropic managed) can choose a lower ceiling, and should have a recipient ready for spend limit emails: at least one is needed, and the Claude Console prompts if there is none. A ceiling can cover one workspace, though never the Default Workspace. It can also cover the entire organization through **Monthly spend limit**, which shows the tier's cap (or **No limit set** for a tier without one) until changed. These limits are set at `platform.claude.com/spending/spend-limits`.